A partial `injection_location` object means one thing on create and another on update for `environment_variable` vault credentials in Claude Managed Agents (beta). The object's `header` and `body` booleans choose where the secret is substituted in a request. On create, a field left out of the object becomes `false`, so this value yields a header-only credential:

```json
{"header": true}
```

On update, each field merges separately, so this value disables body substitution while `header` keeps its current setting:

```json
{"body": false}
```